Mapping webhooks and product events to email templates is one task in setting up transactional email, and preventing duplicate sends is another. A plugin in the Claude marketplace on claude.com claims both of these in its listing. The plugin is called Transactional Email & Deliverability - Automations.app, and it offers 8 skills for transactional emails.